**Q: I've been taking depositions for years and I'm wary of raising facts that hurt us. Why would the deposition-prep skill put bad facts in my outline at all?**

The skill's reasoning is that the witness will be asked about those facts anyway, so counsel should get its version first. The deposition-prep skill in Anthropic's claude-for-legal litigation-legal plugin confronts bad facts with documents, including the ones that hurt, so that counsel learns how the witness will explain them.

Good facts are locked in before any confrontation. They come from the key favorable facts in the plugin's config file, `~/.claude/plugins/config/claude-for-legal/litigation-legal/CLAUDE.md`, limited to those this witness can establish. Documents that support your theory and that the witness authored or received belong with the good facts as well.